**Code review: background sampling loop in a Python MCP server**

Submitted code for a Model Context Protocol (MCP) server:

```python
async def background_task():
    while True:
        await asyncio.sleep(60)
        await session.create_message(...)
```

**Reviewer:** Requesting changes. Sampling is a server asking for LLM assistance through `sampling/createMessage`, and this loop does it on a timer with no client request in progress. SEP-2260, the Final MCP proposal created 2026-02-16, prohibits that for `sampling/createMessage`, `elicitation/create` and `roots/list`.

**Author:** I took it as discouraged, something we could still ship.

**Reviewer:** That reading matches soft deprecation, an option the proposal considered and dropped. It would have used **SHOULD NOT**, and the accepted text says **MUST NOT**. Two reasons were given: MCP never intentionally supported standalone server requests, and leaving the question ambiguous prevents transports from being simplified.

**Author:** Could we declare `sampling.standalone` and opt in?

**Reviewer:** SEP-2260 added no such capability. The name appears there only as a rejected idea. The flag would have meant extra complexity for a use case with no known demand, and it contradicts the "nested" design principle, under which server requests run inside an operation that the client started. Sampling during a tool call follows that principle and remained fully supported:

```python
@mcp.tool()
async def analyze_data(data: str, ctx: Context) -> str:
    result = await ctx.session.create_message(
        messages=[SamplingMessage(role="user", content=...)]
    )
    return result.content.text
```

A timer-driven background task needs an alternative design, for example doing the sampling when a client calls a tool. Please also check the current MCP specification before merging, because the proposal records the design as accepted and does not track changes made after finalization.